A university student set up her M5Stack handheld last week, and now she only wants fresh copies of the programs on it, without rewriting the firmware. The m5-onboard skill in the cwc-makers plugin has a separate script for an already-flashed device, run from the `onboard/` directory of the `moremas/build-with-claude` clone:

```
python3 scripts/install_apps.py --port <PORT> --src buddy
```

This skips re-flashing and just pushes or refreshes the apps. `<PORT>` is whatever the port-finding script `detect.py` printed on the last full run, for example `/dev/cu.usbmodem1101`, `/dev/ttyACM0` or `COM3`. The value `buddy` names the app bundle that the skill ships. If the student has written programs of her own, `--src` also accepts any path to a directory of `.py` files.